**Q: Do I always have to train my own scANVI model from scratch before I can label new cells?**

You don't. The label transfer reference of the scvi-tools skill, in the bio-research plugin of Anthropic's knowledge-work-plugins repository, lists three workflow options for carrying cell type labels from an annotated reference to unannotated query data, and only the first involves training a new model:

1. **Train new model:** train scANVI on the reference, then map the query to it.
2. **Use pre-trained model:** load an existing model, for example one from Model Hub.
3. **scArches:** extend an existing model with the query data. The skill notes that this option preserves the reference.